**Review thread on a proposed weekly dependency job**

The proposal, for a self-hosted Claude Managed Agents server, reads:

```text
Kind:        scheduled deployment (new agent session at set times)
Created by:  Ola, personal sign-in
Inputs:      the billing repository, one uploaded policy file
Uses:        Devon's changelog skill
Tools:       one tool that requires approval
First msg:   "Check dependencies. Ask me if anything is unclear."
```

**On Inputs.** Neither item is possible. For a scheduled deployment, the self-hosted server takes memory stores as its only resources and user messages as its only initial events, which rules out both the repository and the uploaded file. In other respects creation matches the hosted service once the client points at our server.

**On Uses.** This would pass at creation and fail afterward. With a personal sign-in, a deployment whose runs need someone else's skill, subagent or memory store is saved, and then the server refuses all of its runs. Devon's skill falls under that rule.

**On Tools and First msg.** Nobody will be watching, and a run that waits for approval can hold a worker for an hour. Swap in tools that need no approval. Rewrite the message so it says that no one is there to answer questions.

**On timing.** The platform team plans to replace the built-in roles with its own authorization service. After that, scheduled deployments aren't available, and existing ones stop without raising an alert. The job would then need a scheduler such as cron to start each session, so consider building it that way now.

*Status: changes requested.*